A code reviewer flags one line in a solar-quote assistant. When an installer's country isn't known at signup, the code substitutes a stand-in value, with a comment promising to blank it out later.

That cleanup isn't possible. The code creates Claude Platform user profiles, one record per end customer, through `POST /v1/user_profiles`. A value in a profile's `external_user_details` can be replaced later, but it can't be cleared. A placeholder would stay until a real value overwrote it, so unknown values should be left out. These fields are all optional. In the Python SDK:

```python
client = anthropic.Anthropic()

details = {"reference_id": "installer-614"}
if country:
    details["country"] = country

profile = client.user_profiles.create(external_user_details=details)
```

The same rule covers the other fields there: `entity_type`, `reference_id`, `onboarded_at`, `account_status`, `name_hash` and `email_hash`.